**How do I make an iPhone shortcut that has Claude summarize selected text?**

Use the "Ask Claude" action that Claude for iOS provides on iOS 18 and above:

1. Open Shortcuts and tap "+".
2. Add the "Share" action and select the input type you want.
3. Add the "Ask Claude" action.
4. Write a prompt in it, such as:

```
Please summarize the following text: [Shortcut Input]
```

5. Name the shortcut, for example "Summarize with Claude".
6. Optionally, add it to your Share Sheet so it's easy to reach.

After that, select text anywhere in iOS, tap the Share button, and pick "Summarize with Claude" to get the summary. Messages sent through "Ask Claude" count toward your overall usage limit.